**Can I just tell Claude in Cowork to ping me later, like "remind me at 3 to call someone"?**

You can, provided your organization deploys Claude Desktop with its own model provider. In a Cowork task or in one of a project's threads, write something like "Remind me at 3 PM to call Dana," or ask Claude to check on something later. When the time arrives, Claude continues in that same conversation. Claude is also able to set a reminder for itself there, for instance to look again at whether a download has finished. Keep in mind that a reminder in a task on your computer arrives only while Claude Desktop is open, and that reminders of this kind don't come while your organization has scheduled tasks turned off.